The Craft.io MCP (Model Context Protocol) server for Claude includes tools for portfolios and tools for workspaces in Craft.io, a product management platform. The Claude marketplace listing shows these portfolio tools:

```
get_portfolio_fields
get_portfolio_item
get_portfolio_terminology
```

It also shows these workspace tools:

```
get_workspace_custom_fields
get_workspace_terminology
```

Each group has its own terminology tool.